**Q: After lowering effort, my Claude agent makes fewer tool calls and the arguments got shorter. Bug?**

That's expected. The effort parameter in the Claude API (`output_config.effort` in the Messages API) applies to all tokens in the response, not to one part of it. That covers text responses and explanations, tool calls and their function arguments, and thinking when thinking is active. Lower effort therefore also produces fewer and terser tool calls, which matches what you're seeing. Because every output token is affected, effort works whether or not thinking is in use. If your agent needs fuller tool use, try a higher level on a model that supports effort and compare the results.